**Troubleshooting: OpenTelemetry traces break across MCP calls**

*Symptom.* A Model Context Protocol (MCP) implementation sends OpenTelemetry trace context in the `_meta` field of its requests, yet traces are broken and logs no longer correlate.

*A cause to check: key names.* Look at how the keys in `_meta` are spelled. MCP proposal SEP-414 (created 2025-04-25, Final) warns that a namespaced trace key, such as `io.modelcontextprotocol.traceparent` in place of plain `traceparent`, will break traces and log correlation.

*Fix.* Send the keys without a prefix. For OpenTelemetry trace context propagated via `_meta`, SEP-414 names three:

- `traceparent`
- `tracestate`
- `baggage`

*Also check: value formats.* The values under these keys follow the W3C Trace Context and W3C Baggage formats. A sample `traceparent` value from SEP-414 is `00-0af7651916cd43dd8448eb211c80319c-00f067aa0ba902b7-01`.

*Reference points.* Several projects already carry trace context in `_meta`, and SEP-414 lists them as existing implementations. Envoy AI Gateway, Logfire and ToolHive appear on the list, as do the OpenInference MCP instrumentation packages (one for Python, one for TypeScript) and the instrumentation in MCP's C# and Python SDKs. Reading one of them shows how the pattern is applied.

*If SEP-414 and current behavior seem to disagree.* SEP-414, "Document OpenTelemetry Trace Context Propagation Conventions", is a Standards Track proposal kept as a historical record of the accepted design. Later protocol changes are not reflected in it, so consult the current MCP specification and its changelog for authoritative requirements.